**Anonymous and account-bound tools on one MCP server**

Browsing a product catalog needs no identity, but reading an order history does. When a single MCP server offers both kinds of tool to Claude, the anonymous ones can be used at once and sign-in can wait for the others. The server triggers Claude's prompt by answering with a challenge whose form comes from the MCP authorization specification. This design, suited to any connector with some tools that work without the user's identity, is called lazy authentication.